**Question:** I always assumed a tool lookup needs the exact tool name. If Claude just asks for something vague about the weather, would an embedding search really find my tools?

**Answer:** Yes, because semantic search compares meaning rather than exact tool names. The Claude Cookbook's Python recipe "Tool search with embeddings" (November 24, 2025) tested this on an eight-tool library embedded with SentenceTransformer's `all-MiniLM-L6-v2` model. Its `search_tools` function ranks tools by similarity to a query:

```python
test_query = "I need to check the weather"
test_results = search_tools(test_query, top_k=3)
```

The three best matches, with cosine similarity scores, were:

```
1. get_weather (similarity: 0.560)
2. get_forecast (similarity: 0.508)
3. get_air_quality (similarity: 0.401)
```

The query named none of these tools, yet `get_forecast` and `get_air_quality` ranked alongside `get_weather` through related meaning.